**I assumed a tool runner's settings were frozen once `NewToolRunner` returns. Do I have to build a new runner just to raise max tokens partway through?**

No, the same runner can be adjusted. The Anthropic Go SDK's tool runner, which drives the loop between Claude and your tools, has an exported `Params` field, so you can assign new values in the middle of a conversation:

```go
runner.Params.MaxTokens = 2048
runner.Params.MaxIterations = 10
```

Two parameters are exceptions. `System` and `Tools` cannot change during a run unless the runner was created with `DisableThread` set in `anthropic.BetaToolRunnerParams`. That option makes the runner send the whole history with every request instead of keeping the conversation in a message thread, which is the default.